# Briefing: retired resources and bucket verification in Google-managed project Data Controls

**Scope.** This briefing concerns the Claude API's beta Data Controls for Google-managed projects, through which a customer sets encryption keys and Cloud Storage buckets per region for Claude on Google Cloud's Agent Platform. It covers what the API asks of the customer once a region retires a resource, and how buckets are named and checked.

**Retired keys.** A `BetaGoogleManagedProjectRetiredKey` object represents an encryption key that a region has retired. The customer should keep that key usable until the object's `expires_at`.

**Retired buckets.** A `BetaGoogleManagedProjectRetiredBucket` object represents a bucket that a region has retired. Before its `expires_at` arrives, two things should stay in the state they had when the bucket passed verification: the bucket itself, and the access Anthropic has to it.

**Verification failures.** When a storage verification attempt fails a check, the API describes that single check with a `BetaGoogleManagedProjectStorageFailedCheck` object.

**Naming a bucket.** The types `BetaGoogleManagedProjectBucketReference` and `BetaGoogleManagedProjectEffectiveBucket` identify a bucket by its own name and by the project that holds it. Both fields are strings. `bucket_name` gives the Cloud Storage name, and `project_number` gives the number of the Google Cloud project holding the bucket, written in decimal.

**Action for administrators.** For each retired key or bucket, note the `expires_at` value. Until then, keep a retired key usable, and keep a retired bucket and Anthropic's access to it as they stood at verification.